**Fewer grades, fewer runs, more trust**

A hundred model-graded examples may tell a team less than a few graded by a person when the quality in question resists being written as criteria. Sound reasoning in a legal brief produced by a Claude app is one such quality. In that situation, curate a small subset and have it graded by hand, accepting that the eval cannot be run as often. This method is the human spot-check.